Browser microphone pseudo-streaming with Zoom AI Services Scribe uploads audio in short chunks and appends their transcripts in sequence. The `scribe` skill in the Zoom plugin for Claude recommends this starting cadence: a chunk size of `5 seconds`, an acceptable range of `5-10 seconds`, and `2-3` chunk requests in flight. The skill treats the whole approach as a fallback demo pattern and not as the preferred production architecture.